Empty `repositories` and `read_only_repositories` lists on a Claude Tag Bundle mean that the Bundle has no write access entries and no read-only entries. They don't prove that the Bundle grants no GitHub access. A Bundle, which can give Claude access to repositories wherever it is attached in Slack, can still hold access that the lists omit, such as access to a personal account's repositories. This holds for lists read through the Claude Tag API, which is in beta and limited to Claude Enterprise organizations.